The Taplio plugin for Claude gives users two paths once a LinkedIn draft exists. The draft can wait in Taplio for the user, or the user can ask Claude to schedule it. Taplio states that nothing reaches LinkedIn until the user grants Claude permission to schedule or publish, so a written draft does not go out before that permission is given.